# Worked example: reading the Claude sign-in markup piece by piece

A recipe-sharing site has a login page with several sign-in options, and its developer is adding Claude through Claude Platform OAuth (beta). Anthropic's sample HTML for the sign-in button appears below, with the long path data of the logo shortened to `...`. A real page needs the complete path.

```html
<a class="claude-button" href="/auth/claude">
  <svg xmlns="http://www.w3.org/2000/svg" viewBox="0 0 24 24" width="20" height="20" aria-hidden="true">
    <path fill="#D97757" d="..."/>
  </svg>
  Sign in with Claude
</a>
```

**The element.** The button is an `<a>` anchor, and everything else sits inside it: first the logo, then the words.

**The class.** `claude-button` connects the anchor to the Claude button CSS. The markup depends on that CSS, so the developer adds both to the page.

**The link target.** `/auth/claude` is a sample value. It stands for a route on the recipe site's own back end, specifically the route that starts the sign-in. The developer checks what that route is called on the site's server and makes the `href` match it.

**The logo.** The Claude logo is drawn inline as an SVG. Its `viewBox` is `0 0 24 24`, its `width` and `height` are each `20`, and it carries `aria-hidden="true"`. A path with the fill color `#D97757` forms the shape.

**The text.** "Sign in with Claude" follows the closing `</svg>` tag.

The remaining step is placement. The Claude sign-in button goes next to the application's other sign-in options, so the developer pastes the anchor into the same group that holds the site's existing login choices.